Audit logging, TLS certificates, SSO/SCIM, CMEK encryption and compliance documentation for CockroachDB are all topics that structured skills cover in Claude Code. These five make up the listed contents of the security and governance domain. That domain belongs to the CockroachDB plugin for Claude Code, a Claude plugin marketplace entry whose other named domains include operations and lifecycle, and onboarding and migrations.